**Q: I'm new to the Claude Compliance API. When someone changes one of our organization's settings, how do I see what changed and what it was before?**

Call `GET /v1/compliance/activities`, the activity feed, and look in `data` for a `ClaudeOrganizationSettingsUpdated` activity. That activity has an `updates` array, and each entry in it describes one changed organization setting. The entry's `type` names the setting, `current_value` holds the value immediately after the change, and `previous_value` holds the value immediately before it. An entry for turning chat off looks like this:

```json
{
  "type": "chat_enabled",
  "current_value": false,
  "previous_value": true
}
```

Both value fields are optional and can be null, so your parser should handle a missing or null value in either one.